**Reply to a colleague whose coding assistant pauses mid-stream on the Claude API**

Hi Marta,

You wrote that your streamed responses flow normally, stop for minutes when Claude hands a long code block to your `save_snippet` tool, and then resume, while your `get_weather` tool never stalls. That pattern matches the Claude API's default handling of tool input.

Unless told otherwise, the API holds back each parameter of a tool call until that parameter has been fully generated and validated. Only then does it send the `input_json_delta` events, which carry the input as JSON fragments. Something as short as `{"location": "Paris"}` is finished before anyone notices. A code block, file body or document is different: at 20K tokens, the silence lasts multiple minutes.

The remedy is one field on the tool definition, at the same level as `name`:

```json
"eager_input_streaming": true
```

It removes the buffering, so fragments are sent while Claude generates them. Three cautions apply before you ship it.

First, the setting is per tool. Adding it to `save_snippet` does nothing for your other user-defined tools, and in a streamed request each of them should carry it.

Second, the API stops validating the parameter, so your client can receive invalid JSON. If your code has no way of dealing with that, leave the field off until it does.

Third, check whether the tool sets `strict: true`. On Claude Opus 5.6 and Claude Sonnet 5.6, such a tool is still checked even with eager streaming on, and its input can show up all at once at the end. A progress bar that depends on steady fragments may sit still for that tool on those two models.

Best,
Daniel